`APIConnectionError` and `APIStatusError` keep their details in different attributes in the Anthropic Python SDK. `APIConnectionError` is raised when the SDK can't reach the API, or when the request times out, in which case the exception is its subclass `APITimeoutError`; the underlying exception is in `__cause__`. `APIStatusError` is raised when the API returns an error response; `status_code` holds the status, and `response` holds the raw `httpx2.Response` with its headers.